**Q: How is data handled when a Claude request calls a remote MCP server? I figured zero data retention would cover it like any other `/v1/messages` call.**

It doesn't. Requests to `/v1/messages` that include `mcp_servers` use the MCP connector, the beta feature that connects the Messages API to remote Model Context Protocol servers. That feature is not eligible for zero data retention (ZDR), and it is also not eligible for HIPAA.

Anthropic's standard data retention policy applies instead. It covers the data exchanged with MCP servers, which includes tool definitions and the results of tool execution. An existing ZDR arrangement does not extend to the MCP connector.